The agency's login service is down, and Elena, a tenant administrator at a parks department, needs to reach the Claude for Government web portal. She searches the team's password vault for an emergency admin login and finds nothing. None exists: Claude for Government has no local break-glass account and no stored password.

Her way in is the emailed sign-in link. On the web portal's sign-in page she selects **Email me a sign-in link** and receives a link that works once. This route is for Primary Owners and tenant administrators, and it signs them in to the web portal without single sign-on, whether or not single sign-on is connected. Because her tenant has a verified domain, Elena requests the link with an address on one of the tenant's verified domains.